The IDE risk determination in Anthropic's clinical-trial-protocol skill (anthropics/healthcare repository) ends in one of two outcomes, each tied to different approvals. According to the skill, a Significant Risk (SR) determination requires both FDA approval of an IDE (Investigational Device Exemption) and approval from an IRB (institutional review board). A Non-Significant Risk (NSR) determination requires IRB approval only. The skill's README cautions that what it generates is preliminary and does not constitute official FDA or IRB determination or approval.